Autonomous deep-dive diagnostics on a CockroachDB cluster can be requested in Claude Code with a prompt like "Check my cluster health and recommend improvements" or "Diagnose why this query is slow". The Claude plugin marketplace listing that offers these examples directs them to the specialized DBA (database administrator) agent, which is included in the CockroachDB plugin for Claude Code.